A scheduled task can refresh the `/my-voice` writing profile in Claude Cowork on a recurring basis. The person asks Claude to schedule it or opens Scheduled in the sidebar. Each run re-reads the last 90 days of sent mail and Slack and merges what's new into the skill without losing hand-added rules. This example prompt sets a weekly run:

```
Set up a scheduled task for every Sunday at 6pm: re-read my sent mail and Slack from the last 90 days, update the /my-voice profile with anything new, and keep every rule I've added manually intact.
```